**Bypass permissions mode and Microsoft 365 write tools**

Bypass permissions mode, in a Code session of Claude Desktop 20.12914.0 or later, removes the approval prompt from almost all write tools of the local Microsoft 365 connector: Claude calls them without asking the user. Eleven write tools are excluded from this behavior, namely `outlook_delete_event`, `outlook_respond_to_event`, `outlook_set_vacation`, and the eight send tools. Setting a tool to `"ask"` in `toolPolicy` makes Claude ask before every call in every mode.